The Claude Cookbooks `add-registry` command, which adds a notebook to `registry.yaml`, requires the user's review before Claude edits any file. If the author is new, Claude shows the proposed `authors.yaml` entry and adds it after approval. Claude then shows the proposed `registry.yaml` entry, and once the user approves it, appends the entry with the Edit tool.